**Comparison: onboarding data and suitability records in the Wealthbox plugin**

The Wealthbox plugin for Claude ships with five skills, or named advisor workflows for Wealthbox CRM: `orchestrate-onboarding-data`, `prepare-client-meeting`, `manage-client-service-request`, `identify-clients-affected-by-change` and `document-recommendation-suitability`. The first and last in that list both merge several inputs into one result, but they start from different material and end with different products.

| | `orchestrate-onboarding-data` | `document-recommendation-suitability` |
|---|---|---|
| Inputs | Uploaded materials and connected systems | Interaction evidence and current financial data |
| Product | A verified onboarding data set | A complete record of a recommendation |
| Subject | Onboarding information | Client context, recommendation, targeted risk, supporting rationale and resulting work |

As the marketplace listing describes it, the onboarding skill has three jobs. It builds the verified data set, it reconciles sources that conflict, and it routes the information and work that result to Wealthbox. An advisor whose uploaded materials disagree with a connected system is in the situation that the reconciling job addresses.

The suitability skill is described by what its record contains. Interaction evidence is combined with financial data that is current, and the finished record captures the client's context, what was recommended, which risk the recommendation targeted, the rationale supporting it and the work that resulted.

Both descriptions mention resulting work, in different roles. For `orchestrate-onboarding-data`, resulting work is something routed to Wealthbox. For `document-recommendation-suitability`, it is one of the five elements written into the record.